**Telling an agent's search tool a country and time zone**

A country and a time zone can be given to `web_search` in Claude Managed Agents (beta header `managed-agents-2026-04-01`) so that results come back localized. The country must be one that the search provider supports; otherwise the API refuses the request, and the message ends in `user_location.country: not a country the search provider supports`. The time zone must be a valid IANA name such as `America/Los_Angeles`. Both values go in `user_location`, an object on the `web_search` config entry whose fields match those of the Messages API `user_location` parameter. The setting does not apply to `web_fetch`.